**I thought bringing your own key on Claude Platform on AWS was fully self-serve once the AWS side is done. Wrong?**

Partly. Finishing the AWS work doesn't guarantee that the key gets attached. For customer-managed encryption keys (CMEK) on Claude Platform on AWS, two organization-level conditions sit outside your AWS account:

1. The Compliance API is turned on.
2. Anthropic has approved your organization for Access Transparency.

If either is missing, Anthropic can refuse to attach the AWS KMS key to your workspace. The second condition depends on Anthropic's approval and isn't something you grant yourself, so confirm both before you create the key.